**We've had a long thread going with Claude since this morning, and our admin only just connected Jira and Confluence to Claude Tag. Do we have to abandon the thread and start over to use it?**

You can stay where you are, as long as the connector is on in that channel. In a thread that already exists, ask Claude to use the service by name, meaning you mention Jira or Confluence explicitly in your message. For instance:

```text
@Claude can you read PROJ-123 from Jira?
```

Threads started after the **Jira & Confluence** connector was added behave differently: they pick it up on their own. If your admin only wants to confirm that the Atlassian Cloud connection works, a new thread is the place to run that check.